Alter Domus, at the time of Anthropic's case study, was taking its Claude-based platform directly to clients with two products: an AI assistant to let clients ask questions of their own fund data, and a tool that reads and routes incoming client email. The fund administrator also planned to begin piloting agents in Q4 2026. These agents would start process steps on schedule and escalate the exceptions.